**Our workloads get their identities from SPIFFE. Is that unsupported for Claude API federation, given there's no SPIFFE button?**

It works. In the Claude Console's **Connect workload** wizard for Workload Identity Federation, choose **Custom OIDC**, the option for SPIFFE, Okta, and any other standards-compliant provider that lacks a dedicated tile.

Five providers do have tiles: GitHub Actions, AWS, Google Cloud, Microsoft Entra ID, and Kubernetes. Picking one prefills the issuer URL pattern and the match fields that provider's JWTs support. After the provider step, the wizard collects the issuer configuration, the match conditions that incoming JWTs must satisfy, and names for the service account and federation rule it creates.